**Reaching an MCP server on a private network from Claude**

Suppose a company hosts an MCP server within its own private network and wants Claude to work with it. The server is built on MCP, an open standard, but its location is internal to the company. Anthropic's feature for linking Claude to a server in that position is called MCP tunnels. A team that needs to read up on it should look in the Claude Platform docs, because the documentation for MCP tunnels now lives there instead of under connectors in the Claude apps docs.